One Kubernetes Deployment holds the whole tunnel stack when MCP tunnels for Claude Platform are installed on a cluster. The tunnel behind that Deployment can be an existing one from the Claude Console, or a fresh one made by a setup hook. The package that does this installing and attaching is the Anthropic Helm chart. Because the feature is still a research preview, trying it begins with an access request through the form at claude.com/form/mcp-tunnels.